A consultant moves between five client codebases each week. She has a favorite prompt for Claude Code and is tired of copying it into every repository she opens.

She needs a personal command. In Claude Code, a slash command is a prompt saved as a Markdown file, and the directory that holds the file determines where it is available. The command-development skill in Anthropic's plugin-dev plugin explains that personal commands are stored in `~/.claude/commands/` and are available in all projects. The skill recommends them for personal workflows and cross-project utilities, which describes her prompt.

After she saves the file in `~/.claude/commands/`, it appears in `/help` with the label "(user)". That label sets it apart from project commands, which live in a project's `.claude/commands/` directory and are shown as "(project)".